**If I edit a Claude Tag domain entry through the API, do I have to resend everything, and will its ID change?**

No on both counts. In the Claude Tag API (beta, for Claude Enterprise organizations only), a domain entry is a rule in a Claude Tag Bundle that allows or blocks Claude's network requests to the hosts it names. An update changes which requests the entry matches. Any field that you omit keeps its current value, so a request that contains only `methods` leaves the hosts as they were. The entry also keeps its ID, so an ID such as `apr_01Tk7mWb4XcQ9dF2yLs8Vn3e` that you saved earlier still points to the same entry after the update.